Twice a week, someone at a pub-quiz app copies news headlines into a text file so that the question-writing agent has fresh material. The agent runs on Claude Managed Agents on Amazon Bedrock, and the developer would like it to look things up by itself.

The built-in `web_search` tool cannot do the job here. Managed Agents is in beta on Amazon Bedrock for all models, but its agent toolset (the built-in tools Claude uses within a session) comes without web search and web fetch on that platform. The route for a Bedrock agent is an AWS service instead: AWS's Web Search Tool, reached through Amazon Bedrock AgentCore Gateway. With it, the quiz agent can run its own searches and the manual copying can stop. That tool covers web search; the built-in `web_fetch` tool for retrieving a given URL remains unavailable on Amazon Bedrock.